**Seven steps per ticket as a test of context growth**

Handling a support ticket takes several actions: fetch it, classify it, research it, set its priority, route it, draft a reply and close it. An agent can perform them with the tools `get_next_ticket`, `classify_ticket`, `search_knowledge_base`, `set_priority`, `route_to_team`, `draft_response` and `mark_complete`. Repeating them across a queue fills the conversation history with tool results. This customer service agent, built on the Anthropic Python SDK with `claude-sonnet-4-6`, is the worked example in the Claude Cookbook's November 24, 2025 recipe "Automatic context compaction".